Lena, a backend engineer, once closed a ticket because a form said the problem could not be repeated. In fact nobody had tried. Now that she is building an escalation button, she wants a blank answer to avoid reading as a denial.

The `forward_bugs_to_engineering` example in the email-agent demo (`anthropics/claude-agent-sdk-demos`, Actions Specification v2) handles this. It is a TypeScript action template, a one-click chat operation with a `handler` function. The handler gives the optional `reproducible` parameter a default of false:

```typescript
const { emailId, priority, affectedFeature, reproducible = false } = params;
```

The forwarded email body then renders it like this:

```typescript
`**Reproducible:** ${reproducible ? "Yes" : "Unknown"}`
```

A true value prints "Yes", and anything else prints "Unknown", never "No". Lena should note that an explicit `false` also appears as "Unknown", so this wording cannot distinguish an omitted value from a failed attempt to reproduce.